Two measurable numbers anchor the goals Anthropic recommends at the start of an AI-native software development effort. One tracks speed and points to the bottleneck; the other tracks quality and ensures that gains in speed don't come from lowering the integrity of the final output. Unless engineering, security, product and release share the same overall targets, teams can end up at cross purposes. Reaching that agreement is Step 1 in "The path to an AI-native SDLC", published December 17, 2026.